A university's course-catalog search is moving to Vertex, where the IT department already accesses Claude. The C# developer has the main Anthropic SDK installed, types `using Anthropic.Vertex;`, and the namespace does not resolve.

Platform clients for the official Anthropic C# SDK ship as separate NuGet packages, so the main SDK alone does not include them. Each platform has its own namespace and client class:

| Platform | Namespace | Client |
|---|---|---|
| Bedrock | `Anthropic.Bedrock` | `AnthropicBedrockMantleClient` |
| Vertex | `Anthropic.Vertex` | `AnthropicVertexClient` |
| Foundry | `Anthropic.Foundry` | `AnthropicFoundryClient` |
| AWS | `Anthropic.Aws` | `AnthropicAwsClient` |

The developer adds the NuGet package for the Vertex client, keeps `using Anthropic.Vertex;`, and works with `AnthropicVertexClient`. The Bedrock class name breaks the pattern by including "Mantle", and `AnthropicAwsClient` is a separate client from the Bedrock one.